An offer to someone in a new country can accidentally promise more than the law requires or less than the market provides. To prevent that, legal asks which benefits are legally mandatory versus market-standard, and whether the company's standard equity package competes locally. Benchmarking benefits, benchmarking compensation against the local market, and sorting mandatory from supplemental benefits all have to happen before the offer. The international-expansion skill in Anthropic's employment-legal plugin gives this work to HR/Total Rewards.